The CoCounsel Legal connector's Usage Terms, published on its Claude marketplace listing, forbid users to provide Thomson Reuters content to another "Professional AI Tool" or make it available to one. That term covers third-party applications or services whose primary purpose is AI-based legal, audit, tax, compliance, or accounting work. The ban applies when content is passed directly, and equally when it goes through any tool, agent, model, or interface, including a model context protocol (MCP) connection.